The FDA protocol template in the clinical-trial-protocol skill (Anthropic's anthropics/healthcare repository) gives suggestions in Section 10.1.3 for studies whose research data or samples will be coded. Authors can describe how access to the "key" for the code will be limited, describe the security measures used, such as a password-protected database or a locked drawer, and list the names or positions of persons with access to the key.